A unit test of a webhook grant and a real deploy seen arriving in the announcement channel support two different claims. To show that a broken webhook works again, a fictional incident in Anthropic's On-Call Kit uses the second: a deploy started at the true entry point and followed from end to end. The general rule, listed in the kit's deploy-rollout triage reference, is that whichever tools found the bug should be the ones that verify its fix.